The location of data stored at rest and the location of model inference each have their own control on Claude Platform. Storage at rest is governed by workspace geo, and the place where inference runs is governed by inference geo. A developer looking for either control will find it under the feature named data residency.